# Change Review: Firewall Request for Claude Code on Claude for Government

**Request under review.** A network engineer proposes rules for workstations that run the standalone Claude Code command-line tool, signed in through Claude for Government:

> 1. Allow HTTPS on port 443 to the Claude for Government gateway address from the managed settings.
> 2. Allow traffic for Claude Code's usage telemetry and error reports to Anthropic.

**Comment on rule 1: approved, but incomplete.** The gateway rule is correct. It does not cover the last part of sign-in, which happens in the user's browser. Add three destinations for the browser: the Claude for Government host, its sign-in service, and the agency's identity provider. These match what Claude Desktop needs for its own sign-in.

**Comment on rule 2: remove.** This tool sends no telemetry to Anthropic on Claude for Government. The managed settings that connect it to the service shut off usage telemetry and error reporting starting with the first launch, and the organization's settings hold them off after sign-in.

**Missing rule: connectors.** The request says nothing about connectors. Ask the administrator which ones are applied to **Claude Code** on the **Connectors** card. Connector traffic originates on the user's device, so the workstation needs a path to each connector's address. Where a connector uses OAuth, allow its sign-in service as well.

**Outcome.** Returned for revision: keep rule 1, delete rule 2, and add the browser and connector destinations.